**Worked example: editing a casual slide with the ib-check-deck terminology rules**

The ib-check-deck skill, part of the pitch-agent plugin in Anthropic's anthropics/financial-services repository, includes an IB Terminology Reference for investment banking (IB) materials. This example applies it to invented draft text.

*Draft:* "They bought the company, and it's basically a big deal! The target has had a lot of growth and pretty good margins, it's really getting bigger, and it's a good fit. The deal will help with plans to cut costs and make more money."

*Deal terms.* "They bought the company" becomes "the company was acquired". "Big deal" becomes "transformative transaction", and "good fit" becomes "strategic fit" or "compelling strategic rationale".

*Growth and margins.* "A lot of growth" is replaced by "significant growth" or "X% growth". "Pretty good margins" turns into "attractive margins" or "margins of X%". For "getting bigger", the choices are "pursuing growth" and "expanding operations".

*Profit and cost.* "Help with" gives way to "support" or "facilitate". "Cut costs" becomes "implement cost optimization" or "drive operational efficiencies", and "make more money" becomes "enhance profitability" or "drive margin expansion".

*Fillers.* These have no substitute word. "Basically" is removed or clarified, and "really", like "very", is removed or quantified. Had the draft used "kind of" or "sort of", they would be removed or made specific, and "pretty much" would be removed or made precise.

*Mechanics.* Contractions are spelled out, as in "don't" to "do not" and "won't" to "will not". The exclamation point goes, since the reference calls it generally inappropriate for IB materials.

*Revision:* "The company was acquired in a transformative transaction. The target has delivered X% growth and margins of X%, is expanding operations, and offers a strategic fit. The deal will support plans to drive operational efficiencies and enhance profitability."